**Can an approval link be cached?**

No. Picture a customer who clicks your link button, reaches the approval page, leaves, and clicks again an hour later. The second click requires its own pushed authorization request to `auth.claude.com`, because part of the first approval URL is no longer valid. In Claude Platform's Linked billing beta, that part lasts 10 minutes and is spent after a single use. It is the `request_uri`, the value that the pushed authorization request returns for the browser redirect.